**Questions and answers: the Privacy.com plugin**

*What is it, and where is it listed?*
The Claude marketplace lists a plugin named Privacy.com, and its page is claude.com/marketplace/plugins/privacy. The plugin has two stated purposes, managing virtual cards and tracking spending patterns, and a user does both directly from Claude.

*Which kinds of virtual card can it create?*
Two types are named for new cards: Merchant-Locked and Single-Use.

*Can it handle more than one card's settings at a time?*
Yes. Bulk management of card settings from Claude is among the capabilities on the Privacy.com marketplace page.

*How many tools does it provide, and what are they called?*
There are ten. In the order in which the marketplace page shows them, they are:

1. `get_card`
2. `get_pan`
3. `list_cards`
4. `list_transactions`
5. `close_card`
6. `create_card`
7. `pause_card`
8. `unpause_card`
9. `update_card_memo`
10. `update_card_spend_limit`

*Is there a pattern in the tool names?*
Two names start with "get", two start with "list" and two start with "update". The other four each begin with a different action on a card, namely close, create, pause and unpause. Eight of the ten names contain the word "card" or "cards", and the two exceptions are `get_pan` and `list_transactions`.